Priya maintains a deployment script that starts an unattended coding run after each release, and she wants her log to record which run belongs to which release. Her script calls the routine fire endpoint of Claude Code on the web, `POST https://api.anthropic.com/v1/claude_code/routines/{routine_id}/fire`. A routine is a saved prompt, repositories and connectors, and this experimental endpoint starts a new run of one. It needs a claude.ai Pro, Max, Ultra, Team or Enterprise plan with Claude Code on the web enabled.

Success returns `200 OK` with three string fields:

```json
{
  "type": "routine_fire",
  "claude_code_session_id": "session_01HJKLMNOPQRSTUVWXYZ",
  "claude_code_session_url": "https://claude.ai/code/session_01HJKLMNOPQRSTUVWXYZ"
}
```

`type` is always `routine_fire`. Priya logs `claude_code_session_id`, the ID of the session created for this run. The response arrives once the session exists and contains none of the session's output. Because the API is experimental, this shape might change.